To influence how deeply Claude Fable 5.2 reasons, a developer adjusts the effort parameter rather than setting a manual budget. The model then chooses the amount of thinking, guided by that effort level. This behavior is called adaptive thinking, and it is always on for Claude Fable 5.2. Code that uses `budget_tokens` reflects extended thinking, the manual mode found on earlier Claude models.